A coding bootcamp wants to send each instructor a weekly recap of their own Claude Code sessions. The mailer reads the address from the transcript response, finds nothing, and skips everyone.

On the Compliance API's local session messages endpoint, available to Claude Enterprise organizations, `session.user.email_address` is always `null`, because that endpoint doesn't resolve email addresses. A `null` there says nothing about whether the account was deleted.

The address comes from joining `user.id`, which is always set, against the local session list endpoint or the retrieve endpoint:

```bash
curl --fail-with-body -sS \
  "https://api.anthropic.com/v1/compliance/apps/sessions/local/clls_01HxKpLmNoPqRsTuVwXyZaBc" \
  -H "x-api-key: $ANTHROPIC_COMPLIANCE_ACCESS_KEY" \
  -H "anthropic-version: 2026-10-21"
```

On those two endpoints, `user.email_address` is `null` when the account has been deleted or the user is no longer a member of an organization the key can read.